Scripts that call QuickDesign get results and diagnostics on separate streams: JSON goes to stdout, while diagnostic messages go to stderr. Exit codes are returned for use in pipelines. These are output conventions of the `quickdesign` command in the @quickdesign/cli npm package, which also accepts an optional `--human` flag when a person wants pretty-printed output instead.